An accounting software vendor runs an expense categorizer through the Claude API, while its staff chat with Claude under a Claude Enterprise organization. The developer assumes that connecting a company-held Azure key works identically in both places and writes a single checklist.

Two checklists are needed, because customer-managed encryption keys (CMEK) have a different reach in each product. On Claude Platform, the developer adds the key to the organization's list of encryption keys, verifies it, and then attaches it to a workspace in a step of its own. Claude Enterprise applies CMEK to the whole organization and accepts only one key. In either product the commitment is permanent: a key attached to a workspace or added to a Claude Enterprise organization can't be removed or replaced afterward.